**Our on-call alerts just say "Claude auth failed." Can the Python SDK give us anything more specific to page on?**

Yes. The Anthropic Python SDK raises two different exceptions for credential problems. `anthropic.AuthenticationError` means the API key is invalid. `anthropic.PermissionDeniedError` means the API key lacks the permissions that the request needs. Wrap the Claude API call in `try`/`except` and give each exception its own handler, so the alert says which of the two problems occurred:

```python
import anthropic

client = anthropic.Anthropic()

try:
    response = client.messages.create(
        model="claude-opus-5-6",
        max_tokens=1024,
        messages=[{"role": "user", "content": "Hello"}],
    )
except anthropic.AuthenticationError:
    print("Invalid API key")
except anthropic.PermissionDeniedError:
    print("API key lacks required permissions")
```

Replace each `print` with the matching alert.